Local sessions, as the Compliance API defines them, run on users' machines while those users are signed in with their Claude Enterprise account. The covered products are Cowork in Claude Desktop; Claude Code in the terminal, Claude Desktop, or an IDE extension; the Claude Science desktop app; Claude for Microsoft 365 in Excel, PowerPoint, Word, and Outlook; the Claude add-ins for Google Docs, Google Sheets, and Google Slides; and the classic side panel and scheduled shortcuts of Claude in Chrome. Coverage of Claude Science, the Google add-ins, and Claude in Chrome is in beta.